EFS, short for Enterprise Frontier Safeguards, is a Claude Platform beta with limits on who can get it and how it may be used. Eligibility is required, so an organization that Anthropic hasn't approved has to apply before anything else. Having HIPAA readiness turned on rules an organization out. Once granted, EFS covers the organization's internal use only, and the single exception is a company that Anthropic approves to offer EFS to its customers.